**We follow up on invoices at 15 days. How do I make /invoice-chase use that on future runs?**

Skills in the Claude for Small Business plugin update when you correct them. Tell `/invoice-chase` that you chase at 15 days, then ask Claude to add that change to the plugin. When Claude shows you the updated version, save the plugin again, and the next run uses the change. Saving again is your step, so don't stop once the updated version appears.

The same pattern applies to other skills. You can tell `/monday-brief` what to lead with, ask Claude to add it, and save.